For a demo slide, the developer of a board-game rules assistant wants three lines of output from a list command in the Anthropic CLI, `ant`. She passes `--limit 3`, and the terminal fills with every result anyway.

The flag worked as designed. List endpoints in `ant` auto-paginate, meaning the CLI keeps fetching the next page on its own. `--limit` only sets the server page size, so `--limit 3` asks for pages of three and `ant` goes on to fetch all of them. The total stays unbounded.

The flag that caps the total number of results is `--max-items N`:

```sh
ant models list --max-items 3
```

That command returns at most three items. The same distinction holds across the CLI's Claude API list commands: `--max-items` for how many results come back overall, `--limit` for how large each server page is.